**A conversation about what may change in the middle of a message thread**

Two engineers were adding message threads, a beta feature of the Claude API, to a data agent. A thread lets each request after the first send only its new messages.

"Our MCP tokens rotate during long runs," Priya said. "Does a new token break the thread?"

"No," said Tomás. "`mcp_servers` is a fixed field, so it has to match the create request, but each server's authorization token is exempt. We do send the whole field on every request that uses it, because the API keeps neither the URLs nor the tokens."

"And the container?"

"Its `id` isn't stored either, so `container` goes on each request that uses it. The `skills` inside it must keep their original values."

Priya asked what a mistake would look like. Tomás said it would be a 400 error with the code `thread_fingerprint_mismatch`, and the message would name the fields that differ. He listed the other fixed fields: `model`, `tool_choice`, `thinking`, `context_management`, `output_config`, the top-level `cache_control`, and the set of betas in the `anthropic-beta` header.

"I wanted to add `fallbacks` only when a run seems to be in trouble," she said.

"That isn't allowed. For server-side fallback, the field is on every request of the thread or on none."

"Then what can vary?"

"There are three groups. Create-only fields, `system` and `tools`, are sent once. Fixed fields are sent every time, unchanged. Free fields can differ per turn: `max_tokens`, `stop_sequences`, `stream`, `metadata`, `service_tier`, and any field that the message threads documentation doesn't name."

Priya raised `max_tokens` for the final report turn and left the fixed fields in one shared constant.